Which group's members come back from the Claude API's beta List RBAC Group Members call is decided by the URL path. The caller places the group's ID, a string such as `rbac_group_012rppKaSVsmTo6NqRDXQXNF`, into the path:

```
GET /v1/organizations/rbac_groups/rbac_group_012rppKaSVsmTo6NqRDXQXNF/members
```

That segment is the path parameter named `rbac_group_id`. The call works for Claude Enterprise organizations only, as does the rest of the RBAC Groups API.